Two sister companies share an agricultural-equipment support bot. One runs it on Claude Models on Google Cloud (Google managed), the other on Microsoft Foundry (hosted on Anthropic). The shared developer maintains a separate table of allowed models per company, fearing the platforms differ on condensing long chats while recent reasoning survives.

For compaction and preserved thinking, where the API summarizes older turns and thinking blocks in later kept turns can stay valid, one table is enough. Both platforms offer it in beta through the Messages API for the same nine models as the Claude API: Claude Fable 5.2, Claude Mythos 5.2, Claude Fable 5.1, Claude Mythos 5.1, Claude Opus 5.6, Claude Opus 5.5, Claude Sonnet 5.6, Claude Sonnet 5.5 and Claude Haiku 5.5. Requests carry the `compact-2026-09-04` beta header.

The hosting label matters: Microsoft Foundry (hosted on Azure) lists only four of those models.